Claude Opus 5 sits on one list and off another. It isn't among the models with preserved thinking, the feature that determines which thinking blocks from earlier turns a model can use, although Claude Opus 5.5 and Claude Opus 5.6 are. It is among the models on whose requests the Claude API can drop a thinking block produced by another account that is no longer in good standing. Such a drop doesn't fail the request, and Claude Opus 5 answers without that block's reasoning.